A second-hand record shop runs a catalogue cleanup agent on Managed Agents with Claude Opus 5.5 through the Claude API. Three hundred listings in, the owner decides that every entry should note the sleeve's condition. The developer considers editing the agent's `system` field, or repeating the rule on every turn.

The first idea is ruled out, since an agent's own `system` field cannot change during a session. The second is unnecessary. Managed Agents supports mid-conversation system messages on select models, and the developer uses them by sending one `system.message` event containing the sleeve rule. The event takes effect on the turn in which it is sent and on all later turns. That persistence is worth remembering when wording the text: a note written with only the current record in mind would apply to the remaining listings too.